**One pass over all namespaces**

Some work in the self-hosted Claude Managed Agents migration on GKE isn't limited to an environment's namespace. Getting each sandbox, claim, template and warm pool stored as Agent Sandbox `v1beta1` touches objects everywhere in the cluster. For that reason, any other application relying on Agent Sandbox has its objects migrated first. After that, a shell loop lists namespace and name pairs for every type and patches each object with `{}`, which is step 4, "Store every object as v1beta1":

```bash
for type in sandboxes.agents.x-k8s.io sandboxclaims.extensions.agents.x-k8s.io \
  sandboxtemplates.extensions.agents.x-k8s.io \
  sandboxwarmpools.extensions.agents.x-k8s.io; do
  kubectl get "$type" -A \
    -o jsonpath='{range .items[*]}{.metadata.namespace} {.metadata.name}{"\n"}{end}' |
    while read -r namespace name; do
      kubectl -n "$namespace" patch "$type" "$name" --type=merge -p '{}'
    done
done
```